Friends planning travel together may want everyone to vote and each traveler to pay only their own share. That arrangement is called a group trip, and it cannot be set up through Claude. It is found only on the website and the iOS and Android apps of AUTONOMAD, the travel service whose plugin appears in the Claude marketplace.